Reusable platforms, quicker research, agentic workflows across engineering, research and core operations, and a path for engineers' ideas to have live market impact are what Optiver wants from one internal plan. Claude counts among the technologies the trading firm is using to get there. CTO Lance Braunstein leads the strategy, which Optiver calls Tech 2030.